The integrations screen of a virtual-assistant product for real-estate agents lists 30 services, and the product manager wants to know whether a single user can connect every one of them in that user's credential store.

In Claude Managed Agents (beta, header `managed-agents-2026-04-01`), that store is a vault, the collection of credentials tied to an end user, and it holds 20 credentials at most. Thirty connections won't fit in one. The developer can cap connections at 20, or spread a heavy user's credentials over two vaults, since the Python SDK's session call takes a list:

```python
session = client.beta.sessions.create(
    agent=agent.id,
    environment_id=environment.id,
    vault_ids=[vault.id, second_vault.id],
    title="Listing follow-ups",
)
```

When several vaults contain a matching credential, the first vault with a match wins. Tagging both vaults with the same `metadata` maps them back to one user record.